**Decision guide: choosing an identity integration for the Claude Compliance API**

Several identity and access platforms connect to the Claude Compliance API, the interface through which outside security tools read Claude activity. The API is offered to Claude Enterprise plans and Claude Platform customers. Match the question your team is asking to the integration that answers it.

*"How do we get Claude users, groups, and roles into identity management?"* SailPoint and Saviynt both aggregate those three things. SailPoint does so to streamline identity and access management. Saviynt does so to streamline identity governance for Claude Enterprise, enabling centralized visibility, automated access certifications, and lifecycle management.

*"Who has access to Claude, and where does privileged access create risk?"* Rapid7 Surface Command adds Claude Enterprise organizations, users, roles, groups, and settings to its unified asset and identity inventory. It then correlates every Claude account with identity provider, endpoint, and cloud data.

*"Which identity risks surround our Claude usage?"* Silverfort maps Claude identities and activity into its unified identity graph so that security teams can investigate access. The risks it surfaces include dormant privileged users, incomplete offboarding, single sign-on (SSO) bypass, public artifacts, exposed tunnel secrets, and ungoverned MCP (Model Context Protocol) servers.

*"Can we ask questions about our Claude environment in everyday words?"* Sola Security brings Claude Enterprise activity, user access, and conversation data into its AI-powered security platform. Teams query it in plain language, correlate results with identity tools, and find governance risks like overprivileged users and orphaned accounts.

Whichever tool you pick, a Claude Enterprise organization first needs its Primary Owner to enable the Compliance API, because no other role can do so.